**Q: My agent on the Claude API fetched a huge file through a tool on turn 2. It only needed it once. Does it drop out of the conversation by itself?**

No. In a multi-turn agent on the Claude API, a tool result is part of the message history, and that history is the input to every later turn. A bulky result keeps occupying the context window long after the agent has taken what it needed, unless your application manages it. Those leftover tokens are carried into each subsequent request, so cost compounds as the loop continues. One remedy is context editing (beta `context-management-2025-06-27`), whose `clear_tool_uses` edit removes older tool results once the conversation crosses a token threshold that you set.